**In a GitHub Actions job that uses Workload Identity Federation for the Claude API, does Anthropic give me the starting token?**

No, your own identity provider (IdP) does. Workload Identity Federation (WIF), which authenticates workloads to the Claude API with short-lived OIDC tokens, begins when the IdP issues a signed JWT to the workload. In GitHub Actions that JWT comes from the GitHub Actions OIDC endpoint. On most platforms it is already available in a similar way: as a projected service-account token on Kubernetes, from the metadata server on Google Cloud, or from the Instance Metadata Service (IMDS) on Azure. Inside the JWT, `iss` names the provider that signed it, while `sub` and the other claims identify the specific workload.